**Custom component paths in plugin.json**

The fields `commands`, `agents`, `hooks` and `mcpServers` in a Claude Code plugin's `plugin.json` manifest specify custom paths for components. Anthropic's `plugin-structure` skill flags one point as important: custom paths supplement the defaults and do not replace them. Components found in the default directories and components found in the custom paths will both load.

```json
{
  "name": "plugin-name",
  "commands": "./custom-commands",
  "agents": ["./agents", "./specialized-agents"],
  "hooks": "./config/hooks.json",
  "mcpServers": "./.mcp.json"
}
```